**A Python agent and a hosted service that wants a token**

Ingrid, a data analyst, has been writing a wrapper function for every call her Python agent makes to a hosted reporting service. The service's help page now lists an SSE address for agents and asks for a bearer token.

That address is an MCP (Model Context Protocol) server, and the Python Claude Agent SDK can connect to it without her custom wrappers. She gives the server a name, sets `"type"` to `"sse"`, supplies the URL, and sends the token in `"headers"`:

```python
import os
from claude_agent_sdk import ClaudeAgentOptions

options = ClaudeAgentOptions(
    mcp_servers={
        "remote-api": {
            "type": "sse",
            "url": "https://api.example.com/mcp/sse",
            "headers": {"Authorization": f"Bearer {os.environ['API_TOKEN']}"},
        }
    },
    allowed_tools=["mcp__remote-api__*"],
)
```

The wildcard entry `mcp__remote-api__*` permits every tool from the server named `remote-api`. Colleagues working in TypeScript use the identical `type`, `url` and `headers` fields under `mcpServers`.